Only an organization member with the admin role can provision the Claude Platform credential that carries the prefix `sk-ant-admin...`. Code can send it in one of two places when calling the Admin API, Anthropic's interface for managing an organization programmatically: the `authorization: Bearer` header or the `x-api-key` header. That credential is called a Console Admin API key. Some calls need an `org:admin` access token in its place, including by default inviting a member to a Claude Console organization.